**A fishing-charter startup hasn't picked a cloud yet**

Three founders of a fishing-charter marketplace disagree about where to host. One prefers calling Anthropic directly, one knows AWS and one knows Google Cloud. All three want to stop running their own agent loop, and they need to know whether the hosting choice rules that out.

Claude Managed Agents, which replaces a hand-written loop with managed infrastructure, is offered on four platforms:

- Claude API
- Amazon Bedrock
- Claude Platform on AWS
- Claude Models on Google Cloud (Anthropic managed)

The status is beta on every one of them, so each founder's preference has a matching option. One caution concerns Amazon Bedrock: parts of the general migration steps do not apply there as written. If the team chooses Bedrock, it should read the guidance titled Claude Managed Agents for Amazon Bedrock before porting any code.